**Wanting a builder and default cloud credentials at once (Claude in Rust)**

Say a Rust service needs to chain a setting such as a region onto its cloud platform client for Claude, while relying on the AWS or Google credentials already set as defaults. Reaching for `Client::builder()` won't do it, as that entry point never looks for credentials. The platform's `ClientBuilder::from_env()` gives a builder and finds the defaults. When nothing needs to be chained, the platform's `Client::from_env()` finds them too. Both belong to the platform's module in `anthropic::platforms`.